The founder of a small DAO has a picture of arrows and amounts in front of her but still wants a few sentences she can paste into a team update. The tres-tx-story skill, included in the TRES Finance plugin for Claude Code, tells Claude to follow its diagram with a plain-language explanation of 3–6 sentences.

That explanation covers four points: what happened (a swap, transfer, deposit, stake, etc.), who was involved (wallets and contracts in plain terms), what moved and in which direction, and the net result for the organization's wallets. The skill's own example describes a Uniswap swap in which the Main Treasury wallet sent 1,000 USDC, got back 0.412 ETH and paid 0.003 ETH in gas, closing with: "Net result: you traded stablecoins for ETH at roughly $2,476 per ETH."